`server.sh` in the Agent Battle bot server (anthropics/cwc-workshops) pins the Minecraft server version to 1.20.4. The pin was chosen to match what mineflayer 4.20.x, described in the bot's README as the current release line, supports cleanly. Mineflayer is what the bot in `bot.js` is built on, so bumping the Minecraft version usually means bumping mineflayer too.